Once Claude has run out of things to do or say and only a pending tool result can move the task forward, it needs a way to signal that to the application. On the Claude Messages API with async tools, the signal is a tool call with empty input:

```json
{ "type": "tool_use", "id": "toolu_02", "name": "wait", "input": {} }
```

The application does the waiting itself and then answers this call with a `tool_result`. The call belongs to the wait tool, which has to be listed in the request's `tools` for async tools to be used.